Brand tone and voice, product accuracy, and best practices for Google Ads responsive search ads (RSAs) are each covered by Agent Skills that Anthropic growth marketer Austin Lau created. Claude Code checks his campaign data, existing copy and keywords against those skills after asking him to supply them. The whole sequence is triggered by a custom slash command he made for responsive search ads, which he types into Claude:

```
/rsa
```